**One call from raw peak matrix to trained PeakVI model**

Going from a raw single-cell ATAC peak-cell matrix to processed data and a trained PeakVI model can be done in one function call, which hands both back as a tuple:

```python
adata, model = analyze_scatac(
    adata,
    batch_key="sample",
    n_top_peaks=50000
)
```

Left unset, the parameters default to `batch_key=None`, `n_top_peaks=50000`, `n_latent=20` latent dimensions and a Leiden `resolution=0.5`. Anthropic's bio-research plugin supplies this complete pipeline in the PeakVI reference of its scvi-tools skill, under the name `analyze_scatac`.